**Answer now, answer partial, or skip**

Counsel who are not ready for every strategic question about a demand letter have a choice. They can spend roughly 5-7 minutes on the full set (Answer now), take only the questions they feel prepared for (Answer partial), or move on with just the core questions (Skip). The offer comes with a caution: the strategic block is where most of the pre-writing value lives, and a thinner draft results from leaving it out. Claude is directed to present these options, whenever the block is triggered, by the `/demand-intake` skill in Anthropic's claude-for-legal repository.